Generated files go in `outputs/`, and custom skills go in `custom_skills/`, whose subfolders are `financial_analyzer/`, `brand_guidelines/` and `report_generator/`. Python dependencies are recorded in `requirements.txt`, the environment template is `.env.example`, and documentation is kept in `docs/`. Datasets and Jupyter notebooks have their own directories, `sample_data/` and `notebooks/`. This arrangement is the project structure that the Claude Skills Cookbook gives for its `skills/` folder.